Kwame, a data analyst, has the sandbox side running on a workstation down the hall. He wants to hand the agent a task from his laptop without copying identifiers by hand.

In the self-hosted Docker demo of Anthropic's claude-quickstarts repository, a session can be started from any other terminal or machine that has the same `claude-lock.json`, the lockfile where `ant apply` recorded the resource IDs. The IDs are keyed by the file that declares each resource, so `jq` reads them by path:

```sh
agent=$(jq -r '.resources["./agents/sandbox-demo.md"].id' claude-lock.json)
environment=$(jq -r '.resources["./environments/self-hosted.yaml"].id' claude-lock.json)
ant beta:sessions create --agent "$agent" --environment-id "$environment" \
  --initial-event '{type: user.message, content: [{type: text, text: "Which tools do you have? Try each one."}]}'
```

The `--initial-event` flag carries the first user message, where Kwame puts his own text. On the workstation, `start.sh` then logs `[on-work] session=sesn_... (starting)`.